**Trading cache efficiency against tokens when pruning screenshots**

Pruning less often helps the prompt cache but leaves more full-resolution screenshots, and so more tokens, in a computer use agent's context. Two measurements on a representative trajectory show where the balance lies: cache hit rate and total input tokens. The setting that controls this trade-off is `interval`, the prune batch size in Anthropic's cache-aware rolling buffer. "Best practices for computer and browser use with Claude" (May 13, 2026) offers `interval = 25`, along with `keep_n = 3` recent screenshots retained, as reasonable values to begin with and tune.